**Tuning done for Claude Opus 5 has to be earned again**

A developer once settled on an effort level, a system prompt and a handful of skills by testing them on `claude-opus-5`. After the model ID becomes `claude-fable-5-2`, none of those choices should be presumed right. Read the inherited instructions with the new model in mind, and measure cost and latency afresh. For the effort level, let the application's own evals decide by trying the levels again on Claude Fable 5.2, a procedure called the effort sweep.